**Downloading network events for a single scope**

A Claude Tag admin who needs network events for just one scope does not have to take the entire organization's events. Since November 12, 2026, when Claude Code 2.1.323 was released, the download can be narrowed. The admin opens Claude Tag's Activity page, goes to the Network events tab, and uses the Scope filter.